Before proposing a company-wide AI program, an IT director knew her executives would ask which recognizable companies had already tried something similar. Abstract arguments had failed with them before. Anthropic's guide "Building AI agents for the enterprise," introduced in an article dated April 30, 2026, names three: L'Oreal, Lyft, and Rakuten. The guide is organized around what Anthropic calls the three pillars of enterprise AI transformation, and it draws its examples from those organizations, which Anthropic described as doing this work today. It also includes customer stories from the same three companies. Anthropic said it put the guide together to help leaders chart this path, so the director could use it for both a structure and named cases.